The head of a small security operations team must pick an AI model for defensive work that runs for long stretches rather than answering single questions. He also wonders whether he has to build everything himself. Anthropic's cybersecurity solutions page presents Claude Opus for this role and gives three reasons: "Opus reads code carefully, understands real risks, and sustains the long workflows that continuous defense requires." The third reason matches his need for work that keeps going. On the second question, Anthropic says cyber defense powered by Claude Opus is also available through its partners, so a team can reach it that way. These descriptions of Claude Opus are Anthropic's own claims about the model.